Three helpers share the work in a charity's donor-newsletter tool: one gathers stories, one writes, one lays out the issue. The story gatherer tends to spend heavily, and the developer would like to reserve most of the money for the writer.

Claude Managed Agents (beta) offers no such split. A session budget is one cap shared across all threads of a multiagent session, a thread being the isolated event stream where one agent runs, and per-thread caps do not exist. The amount is given in cents, so "500" is $5.

Each thread's consumption is priced at the model that served that thread, so helpers on different models can draw on the cap at different rates. Size the budget for the three combined. For the total spent, rely on the session-level `usage.list_cost`, because per-thread `usage.list_cost` figures do not sum to it.